**`request_options` extras or `anthropic.request`: which one when?**

*I've seen both used for undocumented Claude API things in Ruby and can't tell how they differ.*

Decide by what is undocumented. When the endpoint has a method in the Anthropic Ruby SDK and only a parameter is missing, add it with `extra_query`, `extra_body` or `extra_headers` under `request_options:`. Feed those trusted input only, since they override documented parameters that have the same name.

When the endpoint itself is undocumented, call `anthropic.request` on your client. It keeps the benefit of authentication and retries:

```ruby
anthropic = Anthropic::Client.new
response = anthropic.request(
  method: :post,
  path: '/undocumented/endpoint',
  query: {"dog": "woof"},
  headers: {"useful-header": "interesting-value"},
  body: {"hello": "world"}
)
```

The first mechanism extends a request, and the second reaches a new path.